The owner of a café calls her bookkeeper because last month's supplies total looks too high, and she wants to know what went into it. The bookkeeper needs the report and then the individual entries behind that one number.

With NumbersGame MCP, a Claude marketplace listing that connects QuickBooks Online and Xero to Claude, the bookkeeper can get both. It pulls the standard financial reports: P&L (profit and loss), balance sheet, cash flow, trial balance, general ledger, AR and AP aging (accounts receivable and accounts payable, grouped by age), and transaction lists. According to the listing, a user can also drill from a total straight into the transactions behind it. The bookkeeper therefore asks Claude for the café's P&L, points to the supplies total, and asks for the transactions that make it up.